Floating six months of costs has broken small nonprofits that won reimbursement-basis awards, according to guidance Anthropic published for proposal writing. Because of that risk, such awards get their own cash-flow question during the go/no-go, the stage at which the decision to bid is made. The question belongs to the grant-rfp-writer skill in Anthropic's small-business plugin.